**Cleaning up a very old Claude client and found branches that check responses for `exception` and `truncated`. Dead code, or do I keep them?**

That depends on the version in the client's `anthropic-version` header. Claude API version `2023-06-01` removed the legacy `exception` and `truncated` values from responses. They date from before that version, and the only earlier one is `2023-01-01`, the initial release.

If the client has moved off `2023-01-01`, the branches test for values that were removed, and you can delete them. If it still sends `2023-01-01`, drop them as part of the upgrade. Anthropic recommends the latest version, `2026-10-21`, whenever possible. A client that old may also have a stream reader worth checking, since `2023-06-01` changed the streaming format to incremental completions and named events.